If a Claude app generates an HTML page during an eval case, a runner built with the claude-api skill does two things with it. First, it saves the file beneath the directory of the variant being run, for instance `baseline/out/case_3.html`. Second, it points to that file from the transcript turn that created it:

```json
{"role":"assistant","content":"...","attachments":[{"kind":"html","ref":"baseline/out/case_3.html"}]}
```

Output artifacts therefore live in the `attachments` array of the producing trace turn.